`API Error: Stream idle timeout - no chunks received` is a Claude Code message with two troubleshooting topics attached to it. In general it relates to the streaming idle watchdogs. For setups where Claude Code runs behind a Claude apps gateway, the topic to check is long thinking that ends in proxy timeouts. Whether a gateway is in place determines which of the two to look up.